Thinking blocks are the entries in a Claude API response's `content` array that carry Claude's reasoning. When Claude thinks, they come first, ahead of any `text` and `tool_use` blocks. If the request uses server tools, further thinking blocks can appear after a tool result inside the same response. The count varies: a response may contain none, exactly one, or several in a row. Each block holds one of two things, either reasoning or a single progress update.